**Choosing a Writing Skill in Google Docs Skills - Automations.app**

Four skills in Automations.app's Google Docs Skills plugin, available in the Claude marketplace, start from different material and produce different results. The material in hand points to the skill. The descriptions below follow the plugin's marketplace listing.

**If the starting point is rough notes about a project,** the match is `google-docs-brief-builder`. It turns those notes into a Google Docs project brief. The brief sets out testable outcomes, boundaries, owners and open decisions.

**If the starting point is meeting notes kept in Google Docs,** `google-docs-meeting-decisions` applies. This skill extracts three kinds of item from the notes: decisions, proposals and follow-up actions.

**If metrics and evidence are already on hand,** `google-docs-client-report` fits. It builds concise performance reports in Google Docs, working from the metrics and evidence that are supplied to it.

**If there is a set of sources to draw together,** `google-docs-research-synthesis` is the candidate. Its output is a Google Docs research memo that carries evidence links and states uncertainty clearly.

Two of these skills take notes as input and both mention decisions, so they are worth telling apart. The brief builder produces a project brief in which open decisions are one element alongside outcomes, boundaries and owners. The meeting decisions skill produces an extraction from meeting notes, covering the decisions, the proposals and the follow-up actions found there.